**Q: My home Wi-Fi cuts out now and then, and my laptop likes to fall asleep. Will I need to set up my Claude Code Remote Control session from scratch every time?**

Generally not. Remote Control, which connects claude.ai/code or the Claude mobile app to a Claude Code session running on your own computer, is built to survive interruptions like these. After the laptop sleeps or the network drops, Claude Code reconnects on its own once the machine is online again. This isn't unconditional: Remote Control has documented limitations, and automatic reconnection doesn't happen in some of those cases. The session also runs locally, so it depends on the computer being on and the `claude` process still running.